**Troubleshooting: status messages on the EFS application page**

Companies on Claude Platform, Claude Platform on AWS and Claude Models on Google Cloud (Anthropic managed) apply for Enterprise Frontier Safeguards (EFS, in beta) in Anthropic's Verification Portal. The messages below appear on the application's page.

**There's no form, only Set up organizations or Accept terms.** Your company is eligible already. Continue to Finish setup.

**Right after submitting, a message says the organization isn't eligible yet.** The application never left the portal, so there is no decision to wait for. A sent application reads **In review**.

**The page says Approved and offers Finish setup.** Proceed to setup.

**The page says You're approved and offers Set up organizations.** The EFS terms aren't open to your company. Click **Contact support** to pursue EFS. Where Legacy zero data retention (Legacy ZDR) applies, setup can still give you the data retention exemption, which allows supported Covered Models, the models that require data retention, to be used under Legacy ZDR.

**The page says Setup isn't open for this organization yet.** Approval went through, but this particular organization can't accept the terms. Click **Contact support**.

**The decision reads Not eligible yet.** Either Anthropic declined the application or an approval ended. When the page gives a time for reapplying, wait for it and click **Apply again**. When it gives none, click **Contact support**.

**You don't know when the answer is due.** The application's page shows when to expect it, plus anything that you need to answer or retry. Anthropic emails the result. If you intend to accept the EFS terms, use the wait to work on the program requirements, which can take time to meet.